A wholesale bakery owner tracks her accounts in a tool that is not among the ones Claude's prospecting flow names. She asks whether it can be used anyway.

The grow-pipeline skill in Anthropic's small-business plugin calls its named connectors "the tested paths, not a wall." When the owner wants the flow to use a tool that isn't connected or listed, Claude is told to offer the `build-connector` skill. That skill checks the connector directory first and otherwise connects through Zapier. It never hand-builds against a raw API.

Once the connection exists, her tool joins grow-pipeline like any other optional connector, under the same approval gates. Outreach still needs an explicit batch approval before it sends, and CRM writes still need her yes.